**Q: New to this. I downloaded `customer-bucket-setup-gcs.tf` from the Claude Console. What exactly do I run?**

That Terraform file builds the Google Cloud bucket for customer-owned storage in Enterprise Frontier Safeguards (beta). From the folder holding it, sign in twice with `gcloud`, enable three services on your project, and then initialize and apply:

```bash
gcloud auth login
gcloud auth application-default login
gcloud services enable storage.googleapis.com --project acme-claude-storage
gcloud services enable cloudkms.googleapis.com --project acme-claude-storage
gcloud services enable iam.googleapis.com --project acme-claude-storage

terraform init
terraform apply \
  -var "project_id=acme-claude-storage" \
  -var "project_number=123456789012" \
  -var "organization_id=8a3f2c1e-5b7d-4e9a-a1c6-2f4e8d0b7c35" \
  -var "bucket_name=acme-claude-retention" \
  -var "region=us-east5"
```

These values are examples. The `--project` flag takes your project ID, and the apply needs five variables: `project_id`, `project_number`, `organization_id`, `bucket_name`, and `region`. The Claude Console dialog shows both `terraform` commands with your real values.